**My Claude Code mod keeps a hand-written list of tool names to guess which calls only read things. I figured the `tool.check` event doesn't tell you that. Am I stuck maintaining the list?**

The event has carried that information since Claude Code 2.1.304, released on October 19, 2026. That version added `e.isReadOnly` to a mod's `tool.check` event, and the field is set when the tool call being checked is read-only. Your mod can look at `e.isReadOnly` on the event to tell that a call is read-only instead of inferring it from the tool's name. Run `claude --version` to confirm that your installation is on 2.1.304 or later before relying on the field.